Two uses of the same skill can be treated differently in analytics. In one Cowork session Claude invokes the skill with no slash command involved, and the use is recorded. In another, a user launches it by typing a slash command like `/skill-name`, and the use goes uncounted. This split applies to Claude Code and Cowork in organizations with customer-managed encryption keys. It lowers two sets of Claude Enterprise Analytics API numbers, skill usage and the Cowork skill counts within user activity, which those organizations should avoid when gauging how much Claude Code or Cowork is used.